EFS, short for Enterprise Frontier Safeguards, lets a company that serves Claude give its eligible customers supported models while their safety data sits in a bucket held by the company or the customer. For customer traffic, EFS is in beta on five platforms: the Claude API, Claude Models on Google Cloud (Anthropic managed), Amazon Bedrock (bedrock-runtime), Claude Platform on AWS, and Claude Models on Google Cloud (Google managed). Every one of the five lists a single supported API, the Messages API.